Mei-Ling chairs the governance committee of an after-school mentoring charity. Before anyone writes rules for AI tools, she wants to know what comparable organizations have already done, and she has been collecting links in a spreadsheet one search at a time.

Claude's Research feature fits this first step. The example prompt in Claude Academy's "Generate an AI policy" use case puts it ahead of any drafting:

```
First, use Research to find examples of AI policies from other nonprofits, particularly those serving vulnerable populations or working with youth. I want to understand what governance frameworks are emerging in the sector and what specific protections other organizations are implementing.
```

Mei-Ling can open her request to Claude the same way. In the rest of the prompt she describes her charity and lists the policy sections she needs, so the sector survey and the drafting request go in together.